Reviewing the scripts Claude produced for a parking-garage operator's assistant, a new engineer finds functions that nobody on the team defined or imported. She suspects a bug.

Those functions are the application's own tools. Under programmatic tool calling on the Claude API, which needs code execution tool version `code_execution_20260120` or later, Claude (on supported models such as `claude-opus-5-6`) writes Python that runs in a code execution container. Each tool is invoked there as an awaited function taking one dict of arguments:

```python
status = await check_health({"endpoint": endpoint})
file_info = json.loads(await get_file_info({"path": path}))
```

Tool results come back as strings. The first line uses the string as it is, and the second parses JSON with `json.loads(...)` so that fields such as `file_info["size"]` can be read. Each call reaches her application as a `tool_use` block, and the `content` of her `tool_result` is what the code receives.